Extending a shared definition by merging it with an extra schema is a common JSON Schema habit, and the Claude API rejects it in structured outputs with a 400 error:

```json
{
  "allOf": [
    { "$ref": "#/$defs/code" },
    { "type": "string", "pattern": "^[A-Z]+$" }
  ]
}
```

The cause is a merge of two or more schemas where one directly holds `$ref`. A member that directly holds `anyOf` or `allOf` fails too, and so do members that contradict each other, for instance on `type`. Outside these cases `allOf` is supported. Claude 5.5 and earlier models apply some different rules.